# Competitor Analysis Versus Competitor Summary in `/seo-audit`

The `/seo-audit` skill in Anthropic's marketing plugin (GitHub repository anthropics/knowledge-work-plugins) deals with competitors twice: once while analyzing them and once while reporting the result. The two lists overlap but differ.

**What the analysis compares.** For each competitor, the skill has Claude examine seven areas:

- Keyword overlap: keywords both sites rank for, and where each ranks higher.
- Keyword gaps: terms the competitor ranks for that the user does not.
- Domain authority signals: relative strength based on backlink profiles, referring domains, and content depth.
- Content depth: average length, topic breadth, and publishing frequency.
- Backlink profile observations: the types of sites linking to competitors and the link-worthy content they have produced.
- SERP (search engine results page) feature ownership: which competitor appears in featured snippets, People Also Ask, image packs, or knowledge panels.
- Technical advantages: differences in site speed, mobile experience, and structured data usage.

**What the report shows.** The Competitor Comparison Summary condenses this work into a table:

| Dimension | Your Site | Competitor A | Competitor B | Winner |
|---|---|---|---|---|

Its six rows are keyword count, content depth, publishing frequency, backlink signals, technical score, and SERP feature presence. Publishing frequency is part of content depth during the analysis but gets a row of its own in the summary.

**How the verdicts differ.** The competitor table is relative, since each row names a winner among the sites. The report's technical checklist judges the user's site alone, giving every check a status of Pass, Fail, or Warning.